The `/invention-intake` skill, part of the ip-legal plugin in Anthropic's claude-for-legal GitHub repository, has Claude close its invention screen memo with a notice when the user is a non-lawyer. The notice opens: "This is a screening tool for your disclosure, not a patentability opinion." It goes on to place the filing decision elsewhere. Whether to file a patent, and how to file it, are both described as decisions that belong to a registered patent attorney or agent.